Priya maintains a small plugin for her data team and wants to publish it. Her worry is that a colleague who already has three other plugins installed might type her command's name and get someone else's command instead.

The marketplace-considerations reference in the command-development skill of the plugin-dev plugin (GitHub repository anthropics/claude-plugins-official) addresses this under namespace awareness. A distributed Claude Code slash command should be namespaced so that it does not collide with commands from other plugins. Three naming approaches are listed:

- a plugin prefix: `/plugin-command`
- a category: `/category-command`
- verb-noun: `/verb-noun`

The reference's template settles on the plugin-name prefix, naming its command `plugin-name-command`, and records its reasoning as "Clearest ownership, least likely to conflict". For Priya, that means putting her plugin's name at the front of each command name, so anyone reading it can tell which plugin owns it.